**After a user deletes a chat in claude.ai, can I still read its tags? And why are tags empty across one of our organizations?**

Both situations give you `{}`. The Claude Enterprise Compliance API still lists a chat that a user deleted, with `deleted_at` set, but its `tags` object comes back empty from List chats and Get chat messages. Tags are the key-and-value labels, such as a cost code, that users set on chats.

Tags are also available only to eligible Claude Enterprise organizations. When a chat's organization isn't eligible, its `tags` value is `{}` as well. Neither case produces `null`, and an untagged chat or a chat inside a project returns the same empty object. Checking `deleted_at` tells you whether deletion explains what you see.